`icd10_validate` is a tool of the ICD-10 MCP connector, which works with diagnosis codes. It validates one or more codes for correctness and billability. The Healthcare MCP Tool Reference in Anthropic's Prior Authorization Review Skill (anthropics/healthcare repository) states when to reach for it: "Use for pre-submission claim validation."